A game studio's tools engineer, Mika, runs throwaway experiments in isolated working copies and ends up cleaning stale branches by hand. Some experiments are worth reviewing, while others should vanish completely.

In the TypeScript Agent SDK, the `ExitWorktree` tool exits the current git worktree and returns to the original working directory. Its required `action` decides what remains. `"keep"` leaves both the worktree and its branch on disk, which suits work Mika wants to review. `"remove"` deletes both.

Removing a worktree that has uncommitted files or unmerged commits requires `discard_changes` to be `true`:

```json
{ "action": "remove", "discard_changes": true }
```

That input deletes the worktree and branch even though unfinished work is in them. For an experiment Mika might return to, `{ "action": "keep" }` is the input to use.